Chats and projects are found, together with members and files, in the organization meant for Claude apps such as claude.ai: the Claude Enterprise organization. Someone looking for Developer API keys, service accounts or workspaces should look in the other kind, the Claude Console organization, which is for building with the Claude API and also has members of its own.